`advisor` is the `name` of the Claude API's advisor tool (beta), and its `type` string is `advisor_20260301`. The two values appear together in the tool definition, beside a `model` field that picks the advisor model:

```json
{
  "type": "advisor_20260301",
  "name": "advisor",
  "model": "claude-opus-5-5"
}
```

This server-side tool lets the request's top-level model, the executor, consult a higher-intelligence model for planning in the middle of generation. The advisor chosen has to be at least as capable as that executor.